`k12-lesson-differentiation`, a skill in Anthropic's k12-teacher-skills repository, prescribes a format for scaffold prompts, the supporting prompts printed on student pages. Each gets a short, student-friendly subheading on its own line, for example "Observe the data first" or "Check your thinking", and the prompt follows below as a normal paragraph. A long bold inline label is never used. The subheading names what the student does, not the pedagogy behind it.